Every quarter, a game studio's IT lead asks programmers to clear out old coding sessions that they ran on remote servers and in Windows Subsystem for Linux (WSL). Claude Desktop v18.19841.1 (2026-12-01) added a boolean key that deletes idle SSH and WSL Code sessions: `codeSessionRetentionIncludeSshAndWsl`. In JSON configuration it looks like this:

```json
{
  "sessionRetention": {
    "codeIncludeSshAndWsl": true
  }
}
```

The key is off unless it is `true`, and it does nothing alone: it acts only where `codeSessionRetentionDays`, which sets the retention period, is also set. Both keys go in the same configuration.

The IT lead should warn the team first. Sessions already older than the period plus 7 days can be deleted soon after a device receives the key, and a delete cannot be undone. Files on the SSH host and inside WSL stay where they are.